**Q: I run paid search and paid social campaigns. Is there a Claude plugin built for that kind of work?**

Yes. The Claude marketplace lists a plugin called PPC & Paid Media Skills - Automations.app, made by Automations.app. It bundles 12 agent skills for PPC (pay-per-click advertising) and paid media. According to its listing, those 12 skills cover paid search, paid social, media buying, budget forecasting, campaign QA, creative testing, conversion measurement, attribution, and cross-channel optimization. Among the skills in the Automations.app plugin are `ppc-channel-strategy` for planning across channels, `ppc-budget-forecast` for forecasts and pacing plans, and `ppc-ab-test-design` for paid-media tests. The marketplace page carries an "Add to Claude" link for the plugin.